Write, Edit, Read and Glob are the four tools named for the skill that builds email listeners in Anthropic's Email Agent Demo. They appear on a single line, `allowed-tools: Write, Edit, Read, Glob`, in the frontmatter (the header metadata) of `email-agent/agent/.claude/skills/listener-creator/SKILL.md`. That file, in the claude-agent-sdk-demos repository, defines the skill called listener-creator.